The **Beta** badge is the wrong thing to go by when picking a migration path for a Claude Enterprise MCP tunnel whose page shows a banner or token. Read the banner or token instead. "This is a beta tunnel" means replacement. The remaining two cases look alike: a chart on a `3.0.0-alpha` release needs the alpha upgrade steps, while an install already moved from alpha to 3.0.0 or later uses the standard upgrade. Both of those show a **Beta token** or the message "Use connect tokens for this tunnel".